**Well-formed web tool config still rejected in Managed Agents**

*Q: My hostnames are plain and I'm under the list limit, yet creating the agent fails. What else gets validated?*

Claude Managed Agents also applies provider-dependent checks to `web_search` and `web_fetch` settings. They run at the same moment as the format rules: agent create or update, and session create or update that supplies `tools`. Three things can fail there:

1. A listed domain is one that Anthropic's crawler may not access.
2. `user_location.country`, the two-letter country code in the `web_search` location setting, is unsupported. That message ends with `not a country the search provider supports`.
3. The `timezone` in `user_location` is not a valid IANA time zone name. `America/Los_Angeles` is an example of a valid one.

Read the error message to see which setting was refused.